**Q: Creating a Claude Managed Agents agent with just `{"type": "multiagent_20261001"}`. Everything I leave out is off, yes?**

Only the advisor is off. On create, each omitted member of the `multiagent_20261001` block takes its default: `workflows` is enabled, `subagents` is enabled, and `advisor` is disabled. Your bare block therefore produces an agent that can start dynamic workflow runs (background programs that run many agents in phases) and can delegate tasks to other agents, but has no advisor to consult.

To turn workflows off, say so with `workflows: {"type": "disabled"}`. If you keep them, write `workflows: {"type": "enabled"}` explicitly and set a session budget, since every agent in a run uses tokens. This covers Managed Agents (beta) outside Amazon Bedrock, where only `coordinator` is accepted.